A payroll administrator at a construction company has been told to export "whatever is needed" for a workforce analysis. Her system offers dozens of columns, and she wants to know which to include.

The people-report skill in Anthropic's human-resources plugin, from the knowledge-work-plugins repository, asks the user to upload a CSV or describe the data, and it names the fields that help. For identity and placement, these are employee name or ID, department, and team. For role, they are title, level, and location. Start date is helpful, along with end date if applicable, which covers people who have left. Manager is on the list, as is compensation if relevant. Demographics help for diversity reports, if they are available. She selects those columns, saves the CSV, and uploads it when she runs `/people-report` with the report type she wants.